On a tabletop game's companion app, Claude narrates the outcome of each player's move, streaming text while it calls tools to update the board. The developer restructures the Claude API calls so a full turn completes sooner. Playtesters then say the app feels slower, because the screen stays blank longer before any narration appears.

Two different waits are involved. Time to last token covers the whole task, including every model call and tool run. Time to first visible output is how long until the first text or tool call appears, after any thinking. A change that shortens one can push the other the wrong way. When tuning the whole turn, the developer sets a worst acceptable value for the first output; absent a chosen value, the default limit is no worse than today. Both setups are timed in the same run, on the same tasks, and the restructuring is held to that limit.